**Case comparison: two Claude API agents with large toolsets and different needs**

**Agent one: a form-processing service.** It sends the same long list of tool definitions with every request, the list does not change, and conversations are short. The concern is cost. Prompt caching fits: the definitions are cached once, and thousands of later requests reuse the cached prefix at lower cost. The context window still holds every one of those tokens, which is acceptable because this agent has room to spare.

**Agent two: an operations assistant.** It has 50 tools, uses few of them per turn and runs long loops. Caching alone would reduce its bill and leave its space problem in place. The team layers three features.

First, tool search handles the definitions. Each tool that should stay out of the initial context gets this setting:

```
defer_loading: true
```

The team also adds a tool search tool, so Claude can discover deferred tools on demand. A lookup adds one turn of latency, and baseline context usage falls substantially.

Second, prompt caching amortizes the cost of whichever definitions remain loaded. It overlaps with tool search in subject only: tool search controls whether a definition is in the window, and caching controls what a repeated definition costs.

Third, context editing handles the history. The assistant's loop can produce hundreds of intermediate `tool_result` blocks that mattered once and are no longer needed. Context editing trims them while the conversation continues, without a restart.

The three features can run together in agent two because each covers a separate part of the problem: space for definitions, price of definitions and space for results.